In the team-habits checklist of Claude Academy's "Introduction to Claude Tag" course, a "no" answer leads somewhere. When you indicate that you and your team do not yet practice a given habit with Claude in the chosen channel, the checklist displays two things for that row: a single action to try, and the lesson of the course where that habit is taught.